**Add instructions and Add to memory in Claude Desktop**

**Add instructions** and **Add to memory** are two actions in **Settings > Privacy > Import** that a user takes after Claude Desktop migrates from a cloud provider to Claude Enterprise. **Add instructions** brings over personal instructions that the account doesn't have yet. **Add to memory** brings over memory and depends on the memory settings being on. With this action Claude saves what's useful to the user's memory and writes it in its own words.